`$ANTHROPIC_BASE_URL` stands in for `https://api.anthropic.com` when you write raw HTTP requests to a self-hosted Claude Managed Agents server. The shell variable holds your server's address, which is `http://127.0.0.1:8400` for the quickstart stack. The SDK and the `ant` CLI read the variable themselves. A raw request, such as a cURL call that creates an agent, has the address written in its URL, so you make the substitution there before sending it.